**Is there a downside to leaving on the Claude Console setting that lets API keys perform sensitive actions? It keeps our old scripts alive.**

There is a side effect to weigh: the same setting also lets API keys manage admins. For that reason, an admin of your Claude Console organization should check it.

The setting may be on without anyone on your team having enabled it. On January 7, 2027, API keys lost the ability to perform sensitive actions, such as inviting members, by default. To keep existing scripts working, Anthropic turned the setting on for most organizations whose keys had recently performed such actions. The credential to use for sensitive actions is an access token.